`max_uses`, the per-turn search limit on the Claude Messages API web search tool, is easier to size with typical search counts in mind. A query about a single fact usually needs 1–3 searches. Comparative research, or research that spans multiple entities, can need 10 or more. A value of 5 therefore covers the typical single-fact query but can be too low for a comparison. Failed searches count against the limit too.